An analyst at a bicycle rental company wants to feed a new report from the company's data warehouse. The trips table is large, and he has two worries before connecting anything: who has access to the data, and how much the report's queries will cost.

He can use `data-studio-bigquery-source`, one of the skills in Data Studio Skills - Automations.app, a plugin in the Claude marketplace for Google Data Studio (formerly Looker Studio) dashboards. This skill plans a scoped BigQuery source for Data Studio, which can take the form of a table, a view, or a custom query. It also audits IAM, the settings that govern access, and estimates query cost. The audit and the estimate both come before the source is used, which is the order he needs. He adds the plugin with "Add to Claude" on its marketplace page.